Clearing many chats in one pass on claude.ai carries one risk: "Select all" can also pick up artifacts. A Claude Free or Claude Pro user avoids that by narrowing recent chats beforehand, choosing the "Chats" tab in the library or setting Type to "Chats," which is done on Recents when tabs are visible. After that, hovering over a chat and clicking "⋮" gives access to "Select." More chats are added through their left-hand checkboxes or through "Select all" at the top, and the batch is removed by clicking "Delete" and confirming with a second "Delete."